**Q: I've been treating `requests` in the Claude Enterprise per-user token report as a pure HTTP call count. Is that always right? A few rows with no product look odd.**

It is not always an HTTP count. In rows from the legacy `GET /v1/organizations/analytics/user_usage_report` endpoint, `requests` is normally the number of API requests in that row's scope. For sandbox or code-execution events, though, it counts execution spans rather than HTTP requests, and those rows show up with `product: null`. That may be what your odd rows are, so a sum over every row can mix two kinds of count. The field can also be null, which your parser should allow for. The report requires a Claude Enterprise plan and an API key with the `read:analytics` scope.